**Where does the token overhead of citations land, input or output?**

*Sizing a support bot that answers from product manuals. Should I expect much longer responses once citations are switched on?*

The overhead is on the input side, and it is small. Turning on citations in the Claude API brings a slight increase in input tokens for two reasons: additions to the system prompt and document chunking, the step that divides content into the smallest citable units. On the output side the feature is very efficient, and the quoted passages returned in `cited_text` are not counted as output tokens. Token counting is compatible with citations, so you can use it on citations-enabled requests when you build the estimate.